**The top-level system prompt stays fixed; new instructions travel separately**

The top-level system prompt of a Claude API request should be identical on every request of a conversation when the model uses preserved thinking, meaning that Claude keeps its earlier thinking across turns. Editing the prompt can make that thinking invalid. A new instruction goes instead in a message with `role: "system"`, on a Claude model that accepts system messages, and Claude treats it as coming from the operator, the developer running the application:

```json
{
  "role": "system",
  "content": "Plan mode is off. You can edit files."
}
```